**Request comparison as a harness audit**

Request comparison is a way to check whether an agent harness edits conversation history. Capture the exact requests the harness sends to the Claude API over a few normal turns, then line up each request with the one before it. The two should be the same up to the turns appended at the end. Any other difference, whether in the system prompt, the tool list or an earlier message, is an edit that makes later Claude Fable 5.1 thinking blocks fail the prefix check.